One question settles how broad a SPIFFE match should be in a Claude API federation rule: should every workload registered under the path map to the same Anthropic service account? A yes justifies a wildcard such as `spiffe://prod.example.com/ns/inference/*`. A no means the rule should name the workload as narrowly as possible, down to a full SPIFFE ID like `spiffe://prod.example.com/ns/inference/sa/worker`. The field that holds either value, in the rule's `match` block, is `subject_prefix`.